Weeks of prompt experiments have left a recipe app's developer with a pile of leftover agent runs. She has their IDs in a text file and wants a short cleanup script, but cannot remember what the calls are named.

The Python SDK for Claude Managed Agents has two separate methods for this under `client.beta.sessions`. Calling `delete` deletes a session, and calling `archive` archives it. Each takes the session's ID through the `session_id` keyword argument.

```python
import anthropic

client = anthropic.Anthropic()

# Delete a session
client.beta.sessions.delete(session_id="sesn_011CZxAbc123Def456")

# Archive a session
client.beta.sessions.archive(session_id="sesn_011CZxAbc123Def456")
```

The two lines are alternatives, so her script picks one per ID. One side effect matters to code that still sends events: an archived session can cause `sessions.events.send` to be refused, and retrying does not change that answer.